Market data in the Polywhaler plugin for Claude has five parts. It ranks events by whale volume, meaning volume from large trades, or by their buys with high trade scores, Polywhaler's 0 to 100 algorithmic estimate for a single Polymarket buy. It shows positions built from many smaller fills. It also covers Polymarket's crypto price markets, the Black Swan tail-risk radar and The Prophet's daily briefings.